Before a theatre's box-office agent releases held seats, the house manager has to approve. One evening she approved, the backend crashed before releasing anything, and after the restart the app asked her the same question again because the call still looked unapproved.

The history is misleading on this point. In Claude Managed Agents with async tools, a beta feature under the header `managed-agents-2026-04-01`, a custom tool call that the client already allowed still shows `evaluated_permission` as `ask` (`evaluatedPermission` in Java and PHP, `EvaluatedPermission` in C# and Go). The value alone doesn't say that approval is missing.

After reconnecting, the backend runs the allowed call and returns a `user.custom_tool_result` event without another confirmation. It first checks its record of started calls, since a call that it already started must not be started again.